Preparing slides for a board meeting, a chief technology officer at a retail chain needs an outside figure linking the renewal of old software to what a company is worth. The directors have asked for evidence that doesn't come from her own team.

Anthropic's Code Modernization Playbook cites one. It refers to a Deloitte study, which it describes as recent, suggesting that companies that embrace digital transformation initiatives like code modernization have a 14% higher market value than companies that don't.

To present the number accurately, she should attribute it to Deloitte as cited by the playbook and keep the word "suggests." She should also note its scope: the 14% figure concerns digital transformation initiatives, of which code modernization is given as an example. The playbook uses the study to support its claim that modernization can translate to financial gains.